**Tracing a cache loss to the preceding response**

If cached content is lost when a slow tool's output is finally delivered through the Claude Messages API, look at the response just before that delivery. When it was empty or omitted from `messages`, invalidation can reach back to the previous result. When it stopped at a `compaction` block and the output came immediately afterward, invalidation can start at the most recent result that the call had before that block. Both cases concern the late result, which is how async tools hand over output for an earlier call.